What should a summary say when a sublease never mentions a requested item, such as parking? Anthropic's example prompt for Claude Opus 5.6 settles it with a fixed label, and it rules out introductory text in the same line:

```text
If any information is not explicitly stated in the document, note it as "Not specified". Do not preamble.
```

Ahead of that line come the list of details to extract and the format request, and the document text is placed last. The requested format is bullet points under an XML header for each section, shown this way:

```text
<parties involved>
- Sublessor: [Name]
// Add more details as needed
</parties involved>
```